**Q: I've seen "Generate a one-day meal plan for an athlete that meets their dietary restrictions" held up as a good opening line for a Claude prompt. It looks ordinary to me. What makes it work?**

That single sentence, from Anthropic's "Building with the Claude API" course, immediately gives Claude three pieces of information:

- The action to take: generate.
- What to create: a meal plan.
- The key constraints: one day, for an athlete, meeting dietary restrictions.

Compare it with the weak prompt it replaced in the course, "What should this person eat?" That question names no deliverable and sets no time span. When you draft your own first line, check it for the same three elements: an action, a thing to create, and the constraints.